# Worked example: what a session inherits under a `model` override

This example traces a Claude Managed Agents agent, the stored configuration that sessions reference, through three sessions. The agent's `model` object sets an effort level and `inference_geo`, the pin on the geography that serves model requests:

```json
{"id": "claude-opus-5-6", "effort": "high", "inference_geo": "us"}
```

A per-session override substitutes a whole new `model` object for this one, so each result follows from what the override itself contains.

| Session | Override `model` | Effort | Geography |
|---|---|---|---|
| A | None | `high` | `"us"` |
| B | `{"id": "claude-opus-5-6"}` | Default of `claude-opus-5-6` | Unpinned |
| C | `{"id": "claude-opus-5-6", "effort": "low", "inference_geo": "global"}` | `low` | `"global"` |

Session B repeats the agent's model ID yet loses both settings. Its effort falls to the model's default, and its pin is cleared for that session. Being unpinned, each of its model requests goes to whatever the workspace's default inference geo is at serving time.

Session C gets both values that it states. Two checks can stop it. An effort level unsupported by the override's model yields a 400 error. The pin must also be in the workspace's `allowed_inference_geos`, which the platform tests at session creation and again on every turn, in addition to the test made when an agent is saved.

A multiagent configuration adds one more constraint. The coordinator and every agent on its roster must be geo-uniform, meaning that all share one pin value or all have none. A coordinator pinned to `"us"` cannot be paired with a member pinned to `"global"` or an unpinned member.